# Worked example: auditing four Claude workloads for token counting

An engineering group wants each of its Claude workloads to measure prompt length before sending, so that it can forecast cost. Token counting is the feature that does this: it estimates a message's input tokens ahead of the real request. The group checks its workloads one at a time.

**Workload 1: a Messages API summarizer on Microsoft Foundry.** Counting is available. Microsoft Foundry is one of five cloud platforms where token counting covers all models for the Messages API. The other four are Amazon Bedrock, Claude Platform on AWS, Claude Models on Google Cloud (Anthropic managed) and Claude Models on Google Cloud (Google managed).

**Workload 2: a classifier running Claude Haiku 4.5 on Amazon Bedrock (bedrock-runtime).** Counting is available, and it goes through Amazon Bedrock's own `CountTokens` API. Amazon Bedrock (bedrock-runtime) is a separate entry from Amazon Bedrock, with its own model list, and Claude Haiku 4.5 is on that list.

**Workload 3: a Claude Sonnet 4.6 assistant on bedrock-runtime that may move to a newer model.** Today it can count through `CountTokens`. The bedrock-runtime list holds Claude Haiku 4.5, Claude Sonnet 4.6, Claude Opus 4.5 and Claude Opus 4.6, and nothing else. A move to any model outside those four would remove token counting for this workload on bedrock-runtime.

**Workload 4: an agent built on Managed Agents.** Counting is not available. The feature belongs to the Messages API, and Managed Agents does not offer it.

| Workload | Where it runs | Token counting |
| --- | --- | --- |
| 1 | Microsoft Foundry, Messages API | Yes, all models |
| 2 | bedrock-runtime, Claude Haiku 4.5 | Yes, through `CountTokens` |
| 3 | bedrock-runtime, Claude Sonnet 4.6 | Yes, while it stays on a listed model |
| 4 | Managed Agents | No |